Some teams must carry out authorized, high-risk offensive tests against critical systems like power grids, interbank transfer infrastructure, or flight operating systems. Anthropic's Cyber Verification Program (CVP) has a tier for them, which permits authorized red teaming and pen testing of critical infrastructure and research into the highest-severity techniques. It caps approved users at 25, requires Claude Enterprise or API access, and is closed to individuals. That tier is Specialized Access.